A structured outputs schema may be accepted by Claude Haiku 5.5 or Claude Fable 5.2 and then produce an error on a model later than Claude 5.5. One possible reason is a keyword from outside JSON Schema. Claude Mythos Preview and models numbered 5.5 or lower tolerate most such keywords, whereas later models respond with an error, so depending on them is discouraged. The term for them is nonstandard keywords, and `nullable` from OpenAPI is an example.